A 400 error from Claude Opus 5 at `xhigh` or `max` effort, or upon changing effort for a single message mid-conversation, is the expected result if the request has turned thinking off with `thinking: {"type": "disabled"}`. Either of two edits resolves it. One is removing the `thinking` field entirely (C# and Go call it `Thinking`). The other is selecting adaptive thinking:

```
thinking: {"type": "adaptive"}
```